An administrator may want a machine to reach Claude only through certain providers, for example Bedrock alone, out of the full range of Anthropic API, custom endpoint, Bedrock, Mantle, Vertex AI, Foundry, Claude Platform on AWS and Cloud gateway. Claude Code gained a way to impose that limit in version 2.1.285 (September 29, 2026): the managed setting named `allowedProviders`.